UUID double-encoding is a Zoom REST API requirement that applies to certain meeting UUIDs, an identifier distinct from the Meeting ID. The Zoom plugin's `build-zoom-rest-api-app` skill, in the `anthropics/knowledge-work-plugins` repository, gives two conditions: the UUID starts with `/`, or the UUID contains `//`. A value that meets either condition must be double-encoded. The skill points to its `concepts/api-architecture.md` document for details.